**Saying "Hello!" through a V2 session**

Sending a greeting and reading the streamed reply took three statements in the V2 API of the TypeScript Agent SDK:

```typescript
await using session = unstable_v2_createSession({ model: "claude-opus-4-7" });
await session.send("Hello!");
for await (const msg of session.stream()) {
  // process msg
}
```

The last two lines dispatch the message and loop over the response. The first line obtains the session from `unstable_v2_createSession`, an export of `@anthropic-ai/claude-agent-sdk` that is available up to 0.2.x and absent from 0.3.142.